Tomás keeps a local copy of each agent session's settings for his internal admin panel. His sync code merges incoming tool lists into the old ones, so removed tools linger, and it blanks the title whenever a change notice arrives without one.

The `session.updated` event in Claude Managed Agents on Amazon Bedrock (beta API) includes these optional fields only when they changed:

- `agent` is present only when the update changed `agent` (tools or `mcp_servers`). It is then the full effective configuration, not a diff, so Tomás should replace his copy instead of merging.
- `title` is present only when the title changed. Its absence means the stored title stays.
- `budget` is present only when the budget changed. It holds the new budget when one was set or replaced, and null when the update removed it.

His code must therefore tell a missing `budget` apart from a null one.